**Page-too-large 400 on the local session messages endpoint**

`GET /v1/compliance/apps/sessions/local/{session_id}/messages` is the Compliance API endpoint that returns the transcript of a session run on a user's machine, and it is available to Claude Enterprise organizations. On a very large session it can answer with a 400 whose message says the page is too large to read. That request should not be retried. If it carried `order=desc`, start over and read the session oldest first from its first page, sending no `order` and no `page`. Set the client's request timeout to at least 5 minutes for that read.